`user-profiles` and `customer-zdr-eligibility` are the two `claude-api` Agent Skill subcommands concerned with end customers, the people who use Claude through your product. `/claude-api user-profiles` changes your code to create user profiles and attribute requests. `/claude-api customer-zdr-eligibility` writes code that checks which end customers are eligible for zero data retention (ZDR). Each one needs the latest version of Claude Code. The ZDR subcommand has three further limits: it is unavailable when telemetry is off, when Claude Code runs through a cloud platform, and when it runs through a Claude apps gateway.